**Correct settings, yet setup holds a wrong domain or ID**

It is possible for your configured tunnel ID and domain to agree with the tunnel's page in claude.ai while setup still fails. For a Claude Enterprise MCP tunnel, that outcome shows that setup stored an incorrect domain or ID, which you need to correct. If the comparison does reveal a mismatch, fix the differing setting. On Docker Compose those settings are `TUNNEL_ID` and `TUNNEL_DOMAIN` in `.env`. The log message behind both cases is `Each tunnel has its own domain`.